**We've linked an AWS account to Anthropic before. Will the permissions be identical for our Google Cloud project, and is it write access?**

It's read access, and you shouldn't assume that it matches across clouds. Creating a linked cloud account includes a step where you grant verification access. That step gives Anthropic read access to your cloud, and what it covers differs by cloud. Review what is being granted for the Google Cloud project rather than relying on your AWS experience, and do the same for an Azure subscription.

You can remove the read access later. Unlinking is a separate matter: only Anthropic can unlink an account or move it to another organization.